**Where to find small examples of multi-call LLM designs**

Priya is a backend developer whose team has only ever sent one big prompt per request. Her lead wants her to find out how other people split work across several model calls, and she would rather read short code than a long essay.

The Claude Cookbook has a Python notebook for this. "Basic workflows" sits in the Agent Patterns category and was published by Anthropic on December 19, 2024. It shows three simple multi-LLM workflow patterns, each as one short function: prompt chaining (`chain`, steps in sequence), parallelization (`parallel`, independent subtasks at once) and routing (`route`, a specialized path picked per input).

Priya can use them to explain the options to her team. She should not ship them as they are, because they are sample implementations meant to demonstrate core concepts and are not production code.